**Code review: account-closure script on Claude Platform on AWS**

A pull request adds a script that deletes a departing customer's user profile with the Claude API's beta Delete User Profile endpoint, running against Claude Platform on AWS. The submitted request was:

```bash
curl https://aws-external-anthropic.$AWS_REGION.api.aws/v1/user_profiles/$USER_PROFILE_ID \
    -X DELETE \
    -H 'anthropic-version: 2026-10-21' \
    --aws-sigv4 "aws:amz:$AWS_REGION:aws-external-anthropic" \
    --user "$AWS_ACCESS_KEY_ID:$AWS_SECRET_ACCESS_KEY" \
    -H "x-amz-security-token: $AWS_SESSION_TOKEN" \
    -H "anthropic-workspace-id: $ANTHROPIC_AWS_WORKSPACE_ID"
```

**Endpoint and signing: approved.** The regional host, the `--aws-sigv4` option, the access key pair in `--user` and the session token in `x-amz-security-token` match the AWS form of this call.

**Use case: approved.** An end customer closing their account is an example of when `DELETE /v1/user_profiles/{user_profile_id}` is meant to be used.

**Headers: approved.** This endpoint accepts three optional headers. The script sends two of them, the strings `anthropic-version` and `anthropic-workspace-id`. It leaves out the third, `anthropic-beta`, an array of `AnthropicBeta` values.

**Variable contents: please confirm.** `USER_PROFILE_ID` fills the endpoint's only path parameter, the string `user_profile_id`. It has to hold the profile's own ID in the form `uprof_...`, so check that the script is not loading the customer's ID from our accounts table by mistake.

**Ordering: change requested.** The script currently runs the delete and only afterwards removes the ID from the service that makes Claude API requests. Swap those steps so that the service stops sending the profile's ID first. The User profiles guide covers what follows a delete and is worth reading before merging.